An `organization` permission with the action `capability_access_all` or `capability_access_all_ga` is a blanket grant on a Claude Enterprise custom role. The Admin API lists it as one row and does not expand it into individual features. The first variant covers every product feature. The second covers every feature not labeled beta or research preview. A tally of the role's access should credit everything the variant describes, including features that no other row names. Three things stay outside both variants: model access, the admin-panel permissions prefixed `permission_`, and `inference_hooks_inspection`.